The `bedrock-runtime` endpoint is where Amazon Bedrock serves Claude Opus 4.6, through the InvokeModel and Converse APIs. Models on this endpoint use Bedrock-style model IDs, and the one for Claude Opus 4.6 is:

```
global.anthropic.claude-opus-4-6-v1
```

This differs from `claude-opus-4-6`, the shorter ID that the Claude API and the other platforms use for the same model, including Claude Platform on AWS.